The Key Requirements list for the revenue-by-product table in Anthropic's initiating-coverage skill has six items. Each category shows absolute revenue in $M, its % of total revenue, and its year-over-year (YoY) growth %. The table "must have granular sub-categories (not just 3-5 top-level categories)". It also shows mix shift over time, and all projections link to the Assumptions tab. The list appears in Step 2 of Task 2, Financial Modeling, within the equity-research plugin of the financial-services GitHub repository.